**Does our company's second Claude organization count as "another organization"?**

*We own two Claude organizations and several workspaces. I figured the Managed Agents sandbox restrictions treat anything our company owns as ours.*

They don't. For the Claude API restrictions on cloud sandboxes with `limited` networking in Claude Managed Agents (beta), the boundary is the Claude organization, not the company. "The session's organization" means the organization that runs the session, together with all of its workspaces, so a key from a different workspace in that organization still counts as the session's own. "Another organization" means any other Claude organization, including a second one your company owns. Trusted organizations are an exception: their access tokens and API keys don't count as another organization's, except when a call triggers a Claude Code routine.